# Evaluating a RAG System in Anthropic's Claude Cookbooks

Retrieval Augmented Generation (RAG) is a technique for enhancing Claude's capabilities with domain-specific knowledge. Anthropic teaches it in a cookbook inside the claude-cookbooks GitHub repository, at the path `capabilities/retrieval_augmented_generation`. The cookbook has three parts: `guide.ipynb`, which is the main tutorial notebook; `data/`, which holds data files for examples and testing; and `evaluation/`, which holds evaluation scripts built on Promptfoo.

Promptfoo is the tool that orchestrates the evaluation. It needs node.js and npm on the machine. It can be installed with npm or run directly with npx, and the cookbook takes the npx route.

The evaluation logic is divided between two YAML config files. The file `promptfooconfig_retrieval.yaml` evaluates the retrieval system in isolation, while `promptfooconfig_end_to_end.yaml` evaluates end-to-end performance. The code that checks the results follows the same division: the test logic for the retrieval system lives in `eval_retrieval.py`, and the test logic for the end-to-end system lives in `eval_end_to_end.py`. Promptfoo also has a wide array of built-in tests of its own.

No new test data is introduced for the evaluation. The cookbook takes the same data that `guide.ipynb` used and splits it into two CSV files, `end_to_end_dataset.csv` and `retrieval_dataset.csv`. Each file was given an extra column named `__expected`. That column is what allows assertions, the checks applied to a result, to be run automatically for every row of the dataset.